**Stating requirements once in a Claude Opus 5.5 learning session**

A map-your-understanding session is a conversation in which Claude Opus 5.5 works out what you already know about a topic, finds the misconception underneath your confusion, and teaches from that gap. Starting one takes little: describe a concept you are stuck on and describe what you do understand. Claude builds the explanation from there.

Such a session has three stages. The diagnostic comes first, when Claude asks questions until it locates the point where your reasoning breaks. Artifact construction follows, producing an interactive lesson, a workbook that applies the concept to your own data, and a concept map connecting forward to related ideas. Follow-up requests come last.

Opus 5.5 follows instructions precisely through all three stages, so a requirement given in the opening message still applies when the workbook is built and when you ask a later question. Repeating it is unnecessary, and so are reminders of the "and remember to..." kind.

Consider a learner who can calculate odds but loses the thread when someone explains why a 99% accurate test does not mean a 99% chance of being sick. In her first message she says so, and adds that a good explanation is one she could redo on her own with different numbers. When she later asks for a learning sequence on signal detection theory, information gain and the prosecutor's fallacy, she does not restate that standard. She stated it upfront and can trust Opus 5.5 to carry it through.